# Four Contrasts in Anthropic's roadmap-update Skill

Much of the guidance in roadmap-update, a skill in Anthropic's product-management plugin (GitHub repository anthropics/knowledge-work-plugins), is framed as a pair of alternatives. In three of the pairs below the skill prefers one side, and in the fourth it asks only that the two be told apart.

| Question | What the skill favors | What it rejects |
|---|---|---|
| What is a roadmap? | A communication tool | A project plan |
| How is overcommitment solved? | Cutting scope | Pretending people can do more |
| What should drive a priority shift? | New information | Whim |

**Communication tool versus project plan.** The skill wants a roadmap kept at the right altitude. Themes and outcomes belong on it, and tasks do not.

**Cutting scope versus stretching people.** When the commitments on a roadmap exceed the team's capacity, the skill says something must give. The thing to reduce is scope.

**New information versus whim.** Whenever a roadmap is being reprioritized, Claude is instructed always to ask what changed, so that the shift in priorities rests on something newly learned.

**Roadmap change versus scope adjustment.** This fourth pair is a distinction between two kinds of event, and neither is rejected. The skill defines a "roadmap change" as a strategic reprioritization and a "scope adjustment" as normal execution refinement, and it advises keeping the two separate.